**What happens to a group's Claude Code settings after the group is deleted?**

*I figured deleting an RBAC Group would wipe its Claude Code managed settings too, yet the entry is still listed. Are its old members still getting those settings?*

The entry remaining is normal, and it applies to nobody. In the Claude Code Managed Settings API, a deleted RBAC Group's settings stay in `rbac_group_order`, the order of groups, but they match no member. You can confirm the group's state with the Claude API call `GET /v1/organizations/claude_code/managed_settings/rbac_groups/{rbac_group_id}`: in the response, the `type` inside `rbac_group_status` is `deleted` when the group is no longer one of the organization's RBAC Groups. This API is in beta, is offered to Claude Enterprise organizations only, and needs the header `anthropic-beta: ce-claude-code-managed-settings-2026-10-06` on that request.